Suppose a developer defines an agent in Claude Managed Agents and looks for the place to select a thinking type. A direct Claude API call to `messages/create` makes that selection in the request:

```json
{"thinking": {"type": "adaptive"}}
```

No such place exists on the agent, because Managed Agents handles the thinking configuration on the developer's behalf. The `thinking` field shown above is absent from an agent, so there is nothing for the developer to fill in.